A records analyst at a construction company wants to look back over what colleagues have uploaded to Claude and learn how those files were classified. He isn't trying to stop uploads, only to see the tags afterward.

Claude Enterprise's Compliance API supports this through its Activity Feed, which carries an upload event when a user uploads a file. For Word, Excel, PowerPoint, and PDF files, that upload event can include the IDs of Microsoft Purview sensitivity labels read from the file. The event gives label IDs, so he works from the IDs of his company's labels.

Two limits matter for his review. Anthropic states that not every label or upload is covered, so a missing ID does not prove that a file had no label. Also, label IDs in the Compliance API were in beta as of December 9, 2026, with availability varying by organization.